The scopes `write:members` and `write:rbac_groups` decide which Claude Enterprise invites an Enterprise Admin API key can create with `POST /v1/organizations/invites`. Every invite needs `write:members`. When the invite's `role` is `managed`, the key must hold `write:rbac_groups` as well. An invite with `role` set to `user` and no groups attached needs only the first scope, while a non-empty `rbac_group_ids` list also calls for `write:rbac_groups`.